Workspace is the dimension for dividing cost in a Claude Console organization, and the Usage and Cost Analytics API provides that breakdown. Dividing cost by claude.ai project, or by the labels that an organization attaches to its projects (project tags), is possible only in a Claude Enterprise organization. That second kind of report is still a beta feature, identified by the beta header `analytics-usage-cost-2026-08-24`.